`experimental-claude-tag-2026-10-21` is the beta header of the Claude Tag API. The API has beta status, and Claude Enterprise organizations are the only ones with access to it. Its companion control, Claude Tag read-only mode, shields configuration managed through the API by making claude.ai and Slack refuse certain manual edits while the mode is on. Other manual edits stay allowed.